A coding agent built on Claude may need to look up relevant functions in a repository by meaning. Anthropic does not offer an embedding model for that lookup, but Voyage AI by MongoDB has a latest-generation text embedding model optimized for code retrieval and agentic coding applications. It handles a 32,000-token context and offers vector sizes of 256, 512, 1024, and 2048, defaulting to 1024. That model is `voyage-code-4`, and the previous-generation version it follows is `voyage-code-3`.